Sorting rows, filtering a range, editing a pivot table, adding conditional formatting, and creating a data validation dropdown are all built-in Excel operations that can be delegated with a direct request. The tool that performs them is Claude for Excel, Anthropic's Excel add-in for Pro, Max, Team, and Enterprise plans. Its support does not extend to macros, VBA operations, or data tables.